**`build_lexical_pipeline`**

`build_lexical_pipeline` is the full-text search builder, written in Python, in the Claude Cookbook's MongoDB Atlas recipe for Claude Managed Agents. It returns three aggregation stages: a `$search` stage that runs a `text` query over the fields listed in the config constant `LEXICAL_PATHS`, a `$limit` stage, and a `$project` stage built by the helper `_project_stage()`. The index defaults to `SEARCH_INDEX_NAME`.

```python
def build_lexical_pipeline(query, *, limit, search_index=SEARCH_INDEX_NAME) -> list[dict]:
    return [
        {"$search": {"index": search_index, "text": {"query": query, "path": LEXICAL_PATHS}}},
        {"$limit": limit},
        _project_stage(),
    ]
```